**Worked example: resuming a paused web search on the Claude API**

A research assistant offers Claude the `web_search` server tool. One response ends with `stop_reason` set to `pause_turn` and contains a `server_tool_use` block with no result block. That missing result means the search is still waiting to run.

**First attempt.** The developer builds the follow-up request without the `tools` array and adds a user message reading "continue". The API returns an error containing `was found without a corresponding ... block` (the `...` varies), which signals that the request keeps the waiting tool from running.

Diagnosis uses the message and the earlier `stop_reason`, testing for a missing tool definition first, then `tool_use`, then `pause_turn`. This message ends with ``but no `web_search` tool was provided``, so the first case applies. An ending of `is not available after the last message` would mean the same thing. The developer restores the original `tools` array. An MCP tool, whose call appears as `mcp_tool_use`, would also need the original `mcp_servers`.

**Remaining problem.** The "continue" message is also a fault. After `pause_turn`, the request has to finish on the paused response in the `assistant` role, so the developer removes the added user message.

**Why the same tools matter elsewhere.** On a model with preserved thinking, changing the tools, the system prompt or an earlier message and then sending a thinking block back triggers `The block is bound to a different conversation`. Recovery is to drop the invalid thinking blocks, and prevention is to append updates without editing what was sent.